**Getting Claude to remember earlier messages**

An application that should feel like a natural conversation, rather than a series of isolated questions and answers, needs Claude to have the context of earlier messages. That context has to come from the application's own code, because API calls to Claude are independent of each other. Keeping track of what the user and Claude have said so far is called handling the conversation state, and it is the developer's job when building multi-turn conversations on the Anthropic API.